**`P2` (MCP SDK priority label)**

`P2` is the third of four priority labels in Model Context Protocol (MCP) SDK repositories. It marks moderate issues and valuable feature requests, so it can describe a requested feature as well as a problem. Above it is `P1`, for significant bugs affecting many users, and below it is `P3`, for nice-to-haves and rare edge cases. `P2` is applied only to actionable issues.